# The trailing wildcard in Claude Code Bash rules

A Bash permission rule in Claude Code has the shape `Bash(specifier)`, where the specifier describes shell commands. Without a `*`, the specifier describes a single exact command: `Bash(npm run build)` matches `npm run build`, and `npm run build --watch` falls outside it. The wildcard `*` matches any text, spaces included, so one rule can cover a family of commands. It may sit at the start, in the middle or at the end.

At the end of a rule, the wildcard has three details to learn.

**The space counts.** In `Bash(ls *)` the space after `ls` belongs to the rule. The rule matches `ls -la` but not `lsof`. Remove the space to get `Bash(ls*)`, and `lsof` matches as well.

**The bare command is included.** A final `*` preceded by a space also matches the command with nothing after it. `Bash(ls *)` matches plain `ls`, and `Bash(npm run *)` matches plain `npm run`. This applies only when that `*` is the rule's sole wildcard. `Bash(* --help *)` has two, so it matches `npm --help x` and misses `npm --help`.

**There is a second spelling.** The suffix `:*` is equivalent to a trailing wildcard, which makes `Bash(ls:*)` and `Bash(ls *)` match the same commands. Claude Code recognizes `:*` only at the end of a pattern. In `Bash(git:* push)` the colon is an ordinary character, and the rule won't match git commands.

Rules that Claude Code writes for you use the first spelling: selecting "Yes, and don't ask again" for a command prefix in the permission dialog produces the space-separated form.